Whether a retailer ends up under-stocked during a promotion depends on the forecast for that month, and Anthropic's StockPilot workshop tests its inventory agent on exactly this. The promo-month forecast task carries the ID R8. A separate concern is whether the agent can hand leadership a report they can use. The weekly report task measures that, and it appears in the workshop's 12-task eval suite as R9.